Mei administers the Google Cloud project for a real-estate listings company that uses Claude there. A developer asks her which address to call to register each agency with Anthropic and get back an ID for its requests.

The operation is Create User Profile, a beta endpoint. On Google Cloud (Anthropic managed) it is a POST to a URL that contains the project:

```
https://claude.googleapis.com/v1/projects/$ANTHROPIC_GOOGLE_CLOUD_PROJECT/locations/global/claudeOrganization/invoke/v1/user_profiles
```

The variable `$ANTHROPIC_GOOGLE_CLOUD_PROJECT` holds her project, the location is `global`, and the usual `/v1/user_profiles` path follows `claudeOrganization/invoke`. The developer sends the same JSON body as on the direct Claude API, with `name`, `metadata` and `external_user_details`, and the same `anthropic-version: 2026-10-21` header. The credential differs: this route takes a Google access token instead of an Anthropic API key.